Forklift refresher training was due last week at a distribution centre, and the shift supervisor, Ama, needs to know who has not done it. She is also curious whether workers found the material useful.

The centre's courses sit in the academy of Oneteam, its Employee Experience Platform, and Oneteam's Claude connector can report on them. Claude can list and inspect courses, read learner feedback, and track completion in four states: starting, progressing, finished and overdue. Completion can be viewed organisation-wide or per course, down to individual users, which is the level Ama needs in order to name the late workers. The connector's tools include `list_academy_courses`, `get_academy_course`, `get_course_feedback` and `get_academy_progress`.

Ama could ask Claude to list the courses, find the forklift refresher, show which individual users are overdue on it, and read back the feedback that learners left.